**The `filesRead` relevance signal**

`filesRead` is a field of `relevance.signals` in a Claude Code plugin's `marketplace.json` entry. It takes an array of glob patterns that Claude Code matches against the paths of files Claude has read in the session, in order to decide whether to suggest the plugin. Matching is forward-slash normalized and case-insensitive. The limit is 10 patterns of 256 characters each. Files Claude wrote or edited this session, and the project's auto-loaded `CLAUDE.md` memory files, also count.

```json
"relevance": { "signals": { "filesRead": ["**/*.tf"] } }
```